**A step up from Claude Opus 4.8 at the same price**

Developers paying $5 / $25 USD per million tokens (MTok) for Claude Opus 4.8 can move to a step-change improvement at an identical rate. The newer model thinks by default, outputs up to 128k tokens, and provides a 1M token context window as its default as well as its upper limit. Released July 24, 2026, it is Claude Opus 5, requested with the model ID `claude-opus-5`.